# How to add a network secret as an Admin or User in Claude Code

A network secret is an API key or token stored on a Claude Code cloud environment, outside the session's VM. Anthropic's agent proxy adds it to outgoing requests. Network secrets exist only on Anthropic-hosted environments, and organizations that use customer-managed encryption keys can't save them.

On Team and Enterprise plans, people with the Admin or User role get a shorter **Add secret** form on their own environments. It takes one secret for one host.

1. Open your environment for editing at claude.ai/code and select its **Network secrets** row.
2. Select **Add secret**.
3. In **Host**, enter the single host that should receive the secret, such as `api.example.com`. This form rejects a `*.` wildcard.
4. Choose a **Secret type**. Pick **Token** for a key sent in a request header, or pick **Username and password**.
5. For a token, paste the key into **Token**. If the API expects a header other than `Authorization`, such as `X-Api-Key`, change **Header** to that name.
6. Select the form's **Add secret** button to save.

Once saved, the secret is attached whenever a request's host matches the host you listed. It covers the environment's sessions no matter who started them.

Listing a host also opens a path to it. Sessions can reach that host even if the environment's network access level would otherwise block it, apart from the hosts that never get a secret, such as `api.anthropic.com`. Where the unified HIPAA configuration is applied, an Owner must allow the host first.

A session can read the key if the API repeats it in a response, so save a narrowly scoped one.